**`tab_id` on `left_click_drag` and `left_mouse_down` (Claude Messages API)**

`tab_id` is an optional input field, a string or null, on the `left_click_drag` and `left_mouse_down` tools of the Claude Messages API's browser toolset. It names the browser tab that the tool acts on. When it is omitted, the action goes to the active tab. The following `left_click_drag` input leaves the field out, so the drag happens in the active tab:

```json
{
  "from": { "type": "coordinate", "x": 100, "y": 100 },
  "target": { "type": "coordinate", "x": 300, "y": 250 }
}
```